**Q: The Claude Tag setup page wants a pairing code. Where does it come from?**

Claude issues it in Slack. The pairing code links your Slack workspace to your Claude organization. Once the Claude app is installed, open any channel in that workspace and add Claude:

```text
/invite @Claude
```

Then send this as a new message with no other text:

```text
@Claude connect
```

Claude replies in the channel with a message only you can see, containing the code. The `@Claude connect` command works only for a Slack workspace admin or a Grid org admin; anyone else gets a message naming who to ask. The code works once and expires in 15 minutes. Claude Tag is available on Team and Enterprise plans.